**Who holds the rights to the pK-12 AI Fluency facilitator materials**

Two organizations, Anthropic and the American Federation of Teachers, share a 2026 copyright on a set of materials for leading AI Fluency sessions with pK-12 educators. CC BY-NC-SA 4.0 is the license under which those materials were released. They form the Train the Trainer kit in the Claude Academy course "AI Fluency for pK-12: Train the Trainer".